A UX designer at a kitchenware retailer is scheduling a trial of a new shopping assistant and plans to check later whether people who navigate without a mouse can use it. Anthropic's Enterprise AI Transformation Guide for Retail advises moving that check forward: accessibility testing belongs in the AI pilot phase, not as an afterthought. Under the heading of ADA/WCAG compliance, the guide says AI chatbots, product recommendation interfaces and voice assistants must work with screen readers, support keyboard navigation and meet accessibility standards. For the designer, that means adding screen reader and keyboard tests to the pilot plan itself. Accessibility is one of the four areas the guide says a retail AI governance framework should address.